**Project folders missing from the analysis sandbox**

If code that Claude runs in a project's Chat conversation can't see the project's folders, tool rules in force when the conversation began are a possible cause. In Claude Desktop on third-party (3P), the places to check for the advanced file analysis sandbox are `disabledBuiltinTools`, `builtinToolPolicy` entries set to anything but `"allow"`, and deny or ask rules in Claude Code's own managed settings on the device. A rule in any of them for `"Read"`, `"Grep"`, or `"Glob"` has this effect.